**Q: My understanding is that in Zoom's CRM-Sample app the UI handles click-to-call while the backend pulls call history. Is that right?**

Yes. That division matches the five-step lifecycle that the partner-built Zoom plugin for Claude extracts from the sample in its phone skill reference, `crm-sample-validation.md`:

1. The user authenticates with Zoom OAuth.
2. The server stores the access/refresh token session state.
3. The UI renders the Smart Embed iframe, which the sample uses as a sidebar component.
4. The UI sends a click-to-call command and listens for events.
5. The backend fetches call history and contact data for the CRM views.

Steps 3 and 4 belong to the UI, while steps 2 and 5 belong to the server and backend.